A data engineer maintains an internal dashboard and wants each employee's Claude Code usage and cost in it. Her company is on the Claude Enterprise plan, and she would like to fetch the numbers with a script.

The Enterprise Analytics API does this. On the Enterprise plan it returns per-user usage and cost reports across Claude surfaces, Claude Code included. Her first step is a request to the Primary Owner, who turns the API on and creates a key.

A friend at a smaller company on the Teams plan asks how to copy her setup. His route is different: on Teams, per-user numbers come from exporting the spend report CSV from org analytics. That file lists token usage and estimated spend for each user and each model. On Team plans the spend report appears once an Owner turns on usage credits.